**Q: If I leave the state out of my question to `/wage-hour-qa`, I figure it just gives me a general nationwide answer. True?**

No, the answer is still tied to a jurisdiction. When none is named, the wage-hour-qa skill in the employment-legal plugin (anthropics/claude-for-legal) tells Claude either to ask, or to answer for the state with the most employees and note that it did so.

The type of question also matters. For a question about a specific employee, the relevant jurisdiction is where that person works. For a policy question, Claude is to look at the jurisdictional footprint (the states and countries where the company has employees), pick out those most likely to be the most restrictive on the issue, and research them.